Baseline prose style is the way a model writes extended text, and on Claude Sonnet 5 it might not match what earlier models produced. A shift in long-form writing is possible with any new model, not only this one. Products that rely on a specific voice should take their style prompts, the instructions that define that voice, and re-evaluate them against the Claude Sonnet 5 baseline instead of assuming they still produce the same result.